**Q: We shorten old turns on a duplicate before resending to Claude, keeping the full history intact. Anything to watch when moving that Go code to SDK v2?**

Yes: your duplicate is no longer independent. In v1, `MessageParam` was one struct with `Role` and `Content` fields, so setting `duplicate.Content` changed only the copy. In v2 (API version `2026-10-21`), it is a union whose fields, such as `OfUser`, are pointers. A copy points to the same message as the original, so this edit reaches your stored history too:

```go
duplicate := original
duplicate.OfUser.Content = blocks // original changes as well
```

Build a new message for the shortened turn instead:

```go
shortened := anthropic.MessageParam{OfUser: &anthropic.UserMessageParam{
	Content: blocks,
}}
```